A team lead, Grace, set up a check that inspects shell commands before Claude Code runs them. It fires constantly for her macOS developers. For one Windows developer it fires rarely or never, although Claude runs plenty of commands on his machine.

The check is a `PreToolUse` hook, and its matcher, the pattern compared against tool names, is just `Bash`. On Windows, wherever the PowerShell tool is enabled, Claude treats PowerShell as the primary shell and routes shell commands through it. Those calls use the `PowerShell` tool, so a Bash-only matcher doesn't see them.

Grace should change the matcher to cover both tools:

```
Bash|PowerShell
```

Both tools put the command string in `tool_input.command`, so her script reads the same field whichever tool fired the hook.